**Q: I've got a Foundry API key exported, a bearer token exported, and an active `az login` session. I figured Claude Code would use the API key. Does it?**

It doesn't. In Claude Code on Microsoft Foundry, `ANTHROPIC_FOUNDRY_AUTH_TOKEN` wins over both `ANTHROPIC_FOUNDRY_API_KEY` and the Azure SDK default credential chain, which is the mechanism that would draw on your `az login` session. In your setup, the bearer token is what gets sent, in the `Authorization: Bearer` header of each request. Unset `ANTHROPIC_FOUNDRY_AUTH_TOKEN` if you want to authenticate with the API key. To use Microsoft Entra ID through the default credential chain, leave both variables unset.